**I assumed view-only on a Claude Design prototype means people just see static pictures. Our QA lead needs to check spacing and click through the flow. Does she need edit rights?**

She doesn't. "Can view" access in Claude Design is more than a picture. A viewer opens the design, clicks any element to read its size, spacing and colors, and presses Play to run a clickable artboard (an artboard holds one screen of the prototype). The limit is that a viewer can't change anything.

If you also want her feedback attached to the design, pick "Can comment" under Share. That level includes everything a viewer can do and lets her leave comments on the elements she clicks. As with anyone you invite, she needs a Claude account.